**A refused skill leaves no scan record in Claude Desktop on 3P**

A user of Claude Desktop on third-party (3P) may report that the app refused a skill or plugin while the administrator finds no scan record for it. That is expected when the upload was too large or held a disallowed file: the app explains the reason to the user and sends no record. Files that scans skip, such as PDFs and PNG or JPEG images, are exempt from these rules. The rules are the size and file type limits that come with skill scanning, the app's check for malicious content.